Claude Models on Google Cloud (Anthropic managed) is the Anthropic-operated Claude API reached through a Google Cloud project, and it behaves as the Claude API apart from documented platform exceptions. It is a different offering from Vertex AI, which Google operates. Vertex AI's feature limits do not apply, and `AnthropicVertex` is not its client. TypeScript code uses this beta client:

```typescript
import { AnthropicGoogleCloud } from "@anthropic-ai/google-cloud-sdk";

const client = new AnthropicGoogleCloud();
```